**Update Service Account Workspace Member (Claude API)**

Update Service Account Workspace Member is the Claude API endpoint that updates a service account's membership in a workspace. Its method is POST, and its path carries both the workspace ID and the service account ID:

```
POST /v1/organizations/workspaces/{workspace_id}/service_accounts/{service_account_id}
```

An OAuth access token with the `org:admin` scope is required to call it, and Admin API keys are not accepted.